**Q: I've done a fair number of protocol reviews, and "pre-auth" is often hand-waved. How does the Claude Security plugin's Early Reachability Audit pin down where authentication happens?**

A: Step 2 recovers the boundaries from the code itself. It locates the authentication decisions, meaning the exact code locations where an unauthenticated peer becomes authenticated. One location is recorded per mechanism, each with file:line, so a program with several authentication mechanisms yields several recorded locations. The same step covers the interaction boundary: for client or agent targets, it records which input paths run with zero victim interaction, along with the receiving code. The audit is stage 2 of the attack-surface-analysis skill in Anthropic's Claude Security plugin for Claude Code.